The `.claude/skills` directory at the root of a GitHub repository has a special role in Claude Managed Agents (beta). When the repo is mounted as a `github_repository` session resource, any skills stored in that directory are loaded too. Discovery happens once per session and uses the repository state that was checked out at session start. This loading applies to cloud sandboxes only.